Before resending history, a parcel-tracking agent tidies it up: it trims whitespace from Claude's earlier replies and pretty-prints the courier lookup results. The content looks equivalent to a person, yet the prompt cache keeps missing.

Cache diagnostics, the Claude API feature that compares a request with the one named in `diagnostics.previous_message_id`, reports `messages_changed` here. Its usual causes are history that was truncated or edited, and assistant turns or `tool_result` blocks that were re-serialized differently on resend. Prompt caching requires a byte-for-byte identical beginning, so cosmetic cleanup counts as a change.

Treat the history as append-only, and echo assistant `content` and tool results back verbatim. With the Python SDK, store the response content untouched:

```python
messages.append({"role": "assistant", "content": response.content})
```

Any trimming or formatting belongs in a separate copy used for display, and each `tool_result` block is resent exactly as first sent.